**We've built a fair amount of tooling against Anthropic's hosted Managed Agents. If we move to our own server, do we need a different client library?**

No. In self-hosted Claude Managed Agents, your server is the service as you run it, backed by its own database, and it exposes the same API as the hosted service that Anthropic runs. Your applications and scripts can therefore reach it with the SDK or with the `ant` CLI.

The general Managed Agents documentation also holds for your server, with exceptions. Some features exist only on the hosted service, so compare what your tooling depends on with the documented differences from the hosted service before you commit to the move.